Dictation and voice mode are Claude's two ways of using your voice, and they are built for different moments. Dictation turns speech into text in the message box and fits when you already know what you want to say or do. Voice mode is a spoken back-and-forth and fits when you are trying to figure something out or practice. When the choice is unclear, consider the output you want: text to read and reuse points to dictation, and a conversation points to voice mode.